**Reviewing a teammate's PR: "preserved thinking verified on the Claude API, 0 breaks in 40 captured conversations." Is that enough to approve?**

Not yet. Ask how many turns in those conversations send a `thinking` block back. On models with preserved thinking, such as Claude Fable 5.2 or Claude Haiku 5.5, the API checks each replayed block's `signature` against the `system` prompt, `tools` and earlier messages. A break can appear only where a block is replayed, so a slice that replays none scores perfectly no matter how badly the harness rewrites history. Zero breaks is the desired result when the slice replays thinking on most turns. On any other slice, the zero is a broken measurement and says nothing about the harness.